**Q: Reviewing a teammate's hand-rolled Claude API client. It only sends the `Authorization` header. They say the version header is optional. True?**

That's mistaken. Every direct HTTP request that calls Claude has to carry `anthropic-version`, whose value is the API version, and it also has to carry `content-type` set to `application/json`. The client should add these two lines:

```
anthropic-version: 2026-10-21
content-type: application/json
```

The date shown is an example of an API version value. Your teammate may be used to Anthropic's client SDKs, which send the authentication, version and content-type headers automatically. A hand-written client has to set them itself.